The incident began with a crash in the PDF-parsing path of a comic book distributor's Claude screening service. Soon the prompt and tool call handlers, which had no bugs, stopped receiving traffic as well.

The service is an AI security server for Inference hooks, a Claude Enterprise feature, and the cause was the circuit breaker. It trips on sustained webhook failures (timeouts, non-200 statuses, bad response bodies, unreachable endpoints) that are attributable to the server. Prompt, tool call and file frames all count toward one shared breaker, so the failing file frames were enough to halt every kind of check.

After a trip, enforcement stops, Anthropic stops contacting the server, and the organization's failure handling setting applies to every request. The developer should make the file path catch its own errors and return HTTP 200 with a valid allow or deny verdict inside the timeout.